Greg runs a small construction firm and doesn't like picking from lists by number. When Claude gives him a numbered set of ideas for his bid proposal, he types a loose reply saying he likes most of it but the warranty point can go.

The doc-coauthoring skill in Anthropic's anthropics/skills GitHub repository, a set of instructions that guide Claude through writing documents with a user, allows for this. Its Curation step normally asks the user to say which brainstormed points to keep, remove or combine, with replies such as "Keep 1,4,7,9". If the user gives freeform feedback instead, such as "looks good" or "I like most of it but...", the skill tells Claude to extract their preferences and proceed.

Claude is to parse what Greg wants kept, removed or changed and apply it. In his case, the warranty point is dropped and the work moves on.